**Parsed successfully, yet possibly unfinished**

A long document passed to a tool can be cut short when a Claude API response stops for a reason such as `max_tokens`. With `eager_input_streaming` enabled on that tool, the client already holds the leading part, and it normally parses as a legitimate partial object. Completeness therefore cannot be inferred from a clean parse. The dependable signal is the reason the response ended: the client runs tools only if `stop_reason == "tool_use"` and holds back on any other value.